Daniel, a product owner for a bank's help assistant, has results from two merges. One held its scores. The other dropped by one run on a question that has nothing to do with the change.

In Anthropic's single-agent-loop-kit, the merge step tells Claude what to recommend, and the person makes the call. When a merge holds, the recommendation is to keep it. Once it is kept, the old pair's code and prompts are deleted, and the merged agent gets a row in the inventory and its own verdict. Daniel's other case may be unclear: worse by a single rep on a task the merge should not touch, with no cause in the trace. If the trace shows no cause, the recommendation is more reps, as "When a result is unclear" in `SKILL.md` describes.